**`error.details.error_code` in Download Eligibility List responses**

`error.details.error_code` is the response body field where the Claude API's Download Eligibility List endpoint reports its specific error codes. The endpoint is a beta call for platforms approved by Anthropic, and it downloads one eligibility list version's file. Its codes are `eligibility_list_file_retired` (HTTP 404), `eligibility_list_not_found` (HTTP 404) and `authorization_check_unavailable` (HTTP 503). Like any method, it can also return the general HTTP errors.